Hana, a chief of staff at a payroll software company, hoped to save effort by giving everyone the same metrics page. The CEO now complains that it is too detailed, while the engineers say it lacks what they need.

The metrics-review skill in Anthropic's product-management plugin (GitHub repository anthropics/knowledge-work-plugins) lists "One dashboard for all audiences" among its dashboard anti-patterns, the designs it advises against. Its reason is that executives, PMs (product managers) and engineers need different views; in the skill's words, "One size does not fit all." Hana's remedy is to give each of these groups its own view. A design principle from the same skill helps her decide what each one contains: start with the question, not the data, by asking what decisions the dashboard supports and designing backwards from the decision.